Data residency controls let a developer specify where Claude model inference runs. Anthropic introduced them on the Claude API on February 5, 2026, and the location is set with the `inference_geo` parameter. One option announced at launch was US-only inference, priced at 1.1x. That 1.1x pricing was stated for models released after February 1, 2026.